After a regional nursing conference, organizer Mei-Ling has a pile of attendee feedback in a Jotform survey. She wants to see how sessions were rated, how attendees scored the event when asked about recommending it, which topics keep coming up, and what particular attendees wrote.

The component for this in Jotform's Survey Builder plugin for Claude is `survey-results`. It explores survey responses, ratings, recommendation scores, themes and individual replies, so it covers both the overall picture and single answers. Mei-Ling adds the plugin from the Claude marketplace and connects her Jotform account, which lets her work with forms she can access and explore permitted replies. She then uses `survey-results` on the conference survey to review ratings and recommendation scores, look at themes, and read individual replies.